**Q: My MCP task came back `failed`. If I keep checking on it, could the server retry and flip it back to `working`?**

No. In the MCP Tasks extension, `failed` is one of three terminal statuses, along with `completed` and `cancelled`. Terminal means that once a task reaches that status, its state does not change. A `failed` task stays `failed`, so further `tasks/get` calls will not show it running again, and your client can stop polling. Read the `error` field, which contains the JSON-RPC error details.

The other two statuses, `working` and `input_required`, are not terminal. A task in either of those still has somewhere to go, for example from `input_required` back to `working` after the client answers through `tasks/update`.